Elli Rader, Chief Revenue Officer of the AI-native engineering firm Blank Metal, was asked in a Q&A with Anthropic for the one thing to tell another team getting started with Claude Cowork, the product that gives Claude access to local files and lets it complete tasks autonomously. The reply began, "Start with the Cowork training." Rader added that teams should be given the opportunity and support to build their own things, and said this unlocks creativity that will ultimately drive better use cases.